The date-shaped value `2026-10-21` is the API version that raw HTTP requests to the Claude API send. A developer writing cURL commands, or HTTP code in a language without an official SDK, must state this version on the request, and the header that holds it is `anthropic-version`. Beta feature IDs go in a different header, `anthropic-beta`.

```bash
curl -s https://api.anthropic.com/v1/messages \
  -H "anthropic-version: 2026-10-21" \
  -H "Content-Type: application/json" \
  -H "x-api-key: $ANTHROPIC_API_KEY" \
  -d '{"model":"claude-opus-5-6","max_tokens":16000,"messages":[{"role":"user","content":"Hello"}]}'
```